A data engineer with an existing Max subscription heard that she was eligible for some one-time credit toward coding tasks that run in the cloud. She was planning a busy autumn and wanted two dates for her calendar: the last day to collect it and the day it would run out.

This is the one-time credit for Claude Code cloud sessions, offered to existing Pro and Max subscribers. It has to be claimed by October 7, 2026, and the credits expire November 4, 2026. There are two ways to claim it. She can visit claude.ai/code/claim-credit, or enter this command in the CLI, the command-line interface:

```
/claim-credit
```

On Max the credit is $250, and on Pro it is $100. It is separate from usage limits, and terms apply.